# Decision guide: how much does a required tag enforce in Claude Enterprise?

In Claude Enterprise, a tag is a spend category such as `cost_code`, and its value is a code such as `CC-1042`. An Owner can mark a tag "Required" for projects, for chats and sessions, or for both. The two settings behave differently.

**If most work happens in projects,** set Projects to "Required." This reaches only new projects created on the web, and existing projects are untouched. On the web the value can be changed but not removed, though the Admin API can still remove it. No tag can be locked. Anyone who can edit a project can change its tags and clear those that aren't required. On the new version of projects (beta), tagging is limited to the project's creator or an Admin API key.

**If work happens outside projects,** set Chats and sessions to "Required." Up to five tags can be required this way, and each has to use "Predefined values only." Claude asks for a value:

- before the first message of a new chat or Cowork task
- before the first message of a Claude Code session (2.1.345 or later in the terminal and VS Code)
- when someone creates a routine

Existing chats and projects get no such question.

**If complete coverage is the goal,** neither setting delivers it. The chat requirement is a prompt rather than a block. Work can go untagged in Claude Mobile, Claude for Office, Claude in Chrome, voice mode, incognito chats, the Claude API, Remote Control, background sessions, Cowork scheduled tasks and earlier Claude Code versions.

**If accuracy is the goal,** review the codes yourself. Tags are self-reported, Claude doesn't verify that work matches the chosen project or tag, and a predefined list is not checked against your finance systems.